**Q: Graphite's AI code review worked well from its first attempt, right? I figured they just plugged in a model and shipped.**

It didn't go that way. Graphite, the developer platform that later built its reviewer on Claude, explored AI-powered code review in early 2023 after repeated requests from development teams, and those early experiments were disappointing. In Anthropic's case study, co-founder Tomas Reimers recalled: "The models would hallucinate and confidently claim problems in pull requests that didn't exist." To hallucinate here means to report something that isn't true of the code. Reimers added, "When the bot generated incorrect but specific statements, people were frustrated." Graphite concluded that it needed human-level understanding of code along with high accuracy.